To produce a monthly Claude usage report, Marcus, an operations analyst at a hospital supply distributor, loops over thirty days, makes thirty requests, and merges the rows himself.

A single request can replace the loop. List User Activity, `GET /v1/organizations/analytics/users` in the Claude API's beta organization analytics API, accepts `starting_date`, an inclusive UTC date in YYYY-MM-DD format that cannot be earlier than 2026-01-01. Setting it turns on rollup mode, in which each entity gets one row aggregated over the whole range. Marcus must drop `date` from the call, because a request uses either `date` or `starting_date`, never both.

```http
GET /v1/organizations/analytics/users?starting_date=2026-06-01&ending_date=2026-07-01
```

Here `ending_date` is exclusive, so the range covers June. Data typically lags by a day and may be revised by a few percent later. The endpoint needs a Claude Enterprise plan and a key with the `read:analytics` scope.